**`requires_action` in the idle-break gate**

`requires_action` is the one kind of idle at which a Claude Managed Agents client continues reading the event stream. At any other idle the client stops. This rule is called the idle-break gate, and enabling async tools on a session leaves it in force. What async tools change is the timing of answers: the client responds to each call when its tool-use event arrives and does not wait for an idle.